`instructions` is the compaction setting to reach for when a Claude Messages API request combines `tools` with threshold compaction (beta, the automatic summarizing of older context at a token trigger). Give it a prompt that explicitly forbids tool calls, so the summarization step yields text rather than a `compaction` block with `content: null`. A sentence such as this does the job:

```text
Do not call any tools while writing this summary; respond with text only.
```

Message threads are the exception, because they don't accept `instructions`.